One developer at a regional bike-share operator has written four separate custom functions for Claude: one runs the test suite, one moves old log files, one launches a ridership analysis script, and one installs Python packages. A fifth request from the operations team would mean a fifth function.

All four jobs are shell work, and Claude Platform's bash tool covers them through a single definition. It suits development workflows such as builds, tests and development tools; system automation such as running scripts, managing files and automating tasks; data processing such as handling files, running analysis scripts and managing datasets; and environment setup such as installing packages and configuring environments. The operator declares `{"type": "bash_20250124", "name": "bash"}`, Claude requests each command in a `tool_use` block, and the application runs it in its own bash session.